**Change review: an EFS workspace plan on Google Cloud Storage**

*Proposal:* enable Enterprise Frontier Safeguards (EFS, beta) for a Claude Platform workspace backed by a Google Cloud Storage bucket. Reviewer comments follow each quoted line.

> "Start with Anthropic-managed storage for Sealed Safety Data and move later."

Not possible. The workspace's **Enterprise Frontier Safeguards** card has two settings, **Sealed Safety Data storage** and **Safety Case and Transcript storage**. The first, which sets where the encrypted prompts, responses, and model reasoning go, is required and offers only our own storage.

> "Leave the second setting empty; Safety Cases will reach us anyway."

Only conditionally. On Claude Platform, without a bucket under **Safety Case and Transcript storage**, we get Safety Cases only if our organization has access to the Safety Cases API. Confirm that access or select a bucket.

> "If we skip it now, we'd need a new bucket later."

Incorrect. When the Data retention page shows that setting, we can select the same Cloud Storage bucket either at first save or afterward. (For Amazon S3, the condition is that the bucket can receive Transcripts and Safety Cases.)

> "If the bucket breaks, we have 72 hours, and we can move workspaces off it."

Please rewrite. Anthropic retries failed Sealed Safety Data writes, but we have to restore the bucket within about 46 hours of the request and keep each workspace on it, or we can lose the data. The 72-hour figure is roughly when retries stop; Anthropic then deletes the data. Nobody can recover it, and it doesn't go to Anthropic-managed storage. Add a step to tell our Anthropic account team as soon as we notice a failure.